Check your setup is the third and last part of setting up Enterprise Frontier Safeguards (EFS, beta) on Claude Models on Google Cloud (Anthropic managed). It's also the earliest point at which a workspace created for EFS should receive a request. You reach it after selecting the **Enterprise Frontier Safeguards** card, your storage and your key if you use one, and saving in the Claude Console. Send nothing to the new workspace before then.